**Q: Before I dig into our v1 codebase, what does the official MCP TypeScript SDK give me out of the box?**

According to the Node/TypeScript guide in Anthropic's mcp-builder skill (anthropics/skills repository), the official MCP TypeScript SDK provides four things. The `McpServer` class handles server initialization. The `registerTool` method registers tools on that server. Zod schema integration supplies runtime input validation, so a tool's inputs are described with Zod schemas. And tool handler implementations are type-safe. That list describes v1 of the SDK, published as `@modelcontextprotocol/sdk`, which is the version the guide covers. It suits a project like yours that already depends on v1, while the guide directs new servers to its v2 guide.